Sofia, an Owner in her Claude organization, is configuring a new Slack channel for the documentation team. She wants Claude to open pull requests against the docs repository and would rather not hunt for this one channel in an organization-wide list of GitHub assignments.

Claude Tag lets a GitHub repository be added from a workspace's or channel's own page. In Claude Tag admin settings, Sofia opens the channel's page from the **Channels** tab. Under **Claude's access** she clicks **Add**, selects **Repository**, picks the docs repository on the **Repositories** tab, and clicks **Add**. The page offers the repositories that the Claude GitHub App's installations reach.

Granting repositories takes the **Owner** role or the **Claude Tag Admin** permission. A channel manager can add to their own channel only repositories their GitHub account is an admin of.